Worried about her lost-time totals, a plant controller asks how a stoppage reported by a diagnosis can sit beside stoppages exported from plant systems without one being counted twice or going missing.

The downtime record contract (`downtime-record.md`) of the claude-for-manufacturing plugin, in the GitHub repository anthropics/claude-plugins-official, addresses this by requiring an exact match of shapes. The `daily-production-report` skill already reads downtime events from the MES or historian export. A record arriving from the `breakdown-diagnosis` skill is therefore a row in that same log, not a separate feed. If the two shapes differed, the report would have to reconcile them, and the contract warns that a reconciliation step between two sources of downtime "is precisely how a stoppage gets counted twice or dropped." For that reason the record's stoppage fields are identical to an export row, and no transformation step sits between the two skills.